`reconcileLaggingMeetings` is the example reconciliation scheduler in "Distributed Meeting Creation and Event Processing with Fallbacks", a reference in the Zoom plugin (`partner-built/zoom-plugin` in the GitHub repository anthropics/knowledge-work-plugins). Reconciliation means re-reading meeting state from the Zoom REST API to repair the stored copy. The scheduler elects a leader by wrapping all of its work in `withLock` on the key `'zoom:reconcile:leader'`, so only the instance that acquires this distributed lock reconciles.

```ts
await withLock(deps.lock, 'zoom:reconcile:leader', async () => {
  const lagging = await deps.stateStore.listLagging(5 * 60_000, 250);
  for (const item of lagging) {
    await deps.reconcile(item.meetingId, item.hostUserId);
  }
});
```